**Sentence-by-sentence TTS and its audio quality problem**

Sentence-by-sentence text-to-speech (TTS) sends each completed sentence of Claude's streamed reply to ElevenLabs as a separate request. The Claude Cookbook's ElevenLabs voice assistant notebook, which uses `claude-haiku-5-5` with the TTS model `eleven_turbo_v2_5`, finds that latency is excellent but the audio sounds disconnected and unnatural. Prosody, meaning rhythm, stress and intonation, does not flow smoothly from one sentence to the next. The TTS model has no context about what follows, so it treats every sentence as a standalone utterance.